Priya runs internal tooling for a logistics company, and each quarter her director asks how the organization uses Claude: overall activity, individual people, chat projects, connectors, plugins, skills and artifacts. She writes her reports in Go and wants to know where all of this sits.

The Anthropic Go SDK (`anthropic-sdk-go`) groups these reports under `client.Organization.Analytics`. Seven resources live there, and each has a `List` method: `Summaries`, `Users`, `Apps.Chat.Projects`, `Connectors`, `Plugins`, `Skills` and `Artifacts`. Every one of them sends a GET request to a path below `/v1/organizations/analytics/` and returns two values: a `*pagination.PageCursor[...]` page of results and an `error`. Because the calls share that shape, Priya can handle them alike, changing only the params struct and the item type.

```go
// query is an anthropic.OrganizationAnalyticsSkillListParams
page, err := client.Organization.Analytics.Skills.List(ctx, query)
```